An enzyme engineer named Tunde Kurt has one amino acid sequence from a colleague and almost no context. He would like to know what family it belongs to, what domains it carries, which genes sit beside it, and where it was found.

The mgdb plugin for Claude, a read-only metagenomic database of proteins from public sequence archives, is built for this sequence of questions. The first step is to look the protein up by its sequence, or to match it to close known relatives. From there, mgdb shows the protein's family, its Pfam domains, the neighboring genes, the nearby DNA and the samples it came from. Tunde gives Claude the sequence and asks it to use mgdb to find the match and then walk through each of those details.